A trust-and-safety analyst at an online tutoring company learns that Anthropic has flagged one message for her organization to look at. She wants to read exactly what was sent and what came back.

Anthropic's beta Compliance API answers this with the Get Review Item endpoint. It returns a message that Anthropic flagged for the organization to review, and the result includes both the request and the response:

```
GET /v1/compliance/review/items/{item_id}
```

She replaces `{item_id}` with the ID of the item. One condition applies. If the message was recorded with a user profile, she also sends that profile's ID in the `anthropic-user-profile-id` header. The path identifies the flagged item, and the header supplies the profile under which the message was recorded.